**Q: What happens when I ask Claude to triage my Outlook inbox?**

Claude for Outlook, the add-in that brings Claude into your inbox, sorts your messages into three groups when you ask it to triage. The first group is what needs your response. The second is what Claude can draft for you. The third is noise. For replies that Claude writes, the drafts land in Outlook's compose pane, and nothing goes out until you click send. Anthropic released Claude for Outlook as a public beta for all paid plans, as part of Claude for Microsoft 365.